During code review, Kenji notices that a colleague's script for listing the company's Plugin collections lacks a beta header he saw in an older script. He wonders whether the new one is broken.

It is fine. For List Plugin Marketplaces in the Claude Plugins API, the `anthropic-beta: ce-plugins-2026-09-01` header is accepted but not required. The condition is that a request without it must send `anthropic-version`, and the colleague's call does:

```bash
curl https://api.anthropic.com/v1/organizations/plugin_marketplaces \
    -H 'anthropic-version: 2026-10-21' \
    -H "Authorization: Bearer $ANTHROPIC_API_KEY"
```

What Kenji should reject is a script that drops both headers. Headers don't change eligibility: the Plugins API is available to Claude Enterprise organizations only, not to Claude Platform (Claude Console) organizations or to organizations with HIPAA readiness enabled.